**The `user.custom_tool_result` event in Managed Agents**

`user.custom_tool_result` is the event a client sends to provide the result of a custom tool execution in a Managed Agents session (beta, Claude API). Its `custom_tool_use_id` field holds the id of the `agent.custom_tool_use` event that the result corresponds to. The optional `is_error` boolean states whether the execution resulted in an error. The `stop_reason.event_ids` field of a `session.status_idle` event can also list that id, but the idle event can come much later, or never.